**Q: I heard that more thinking didn't help Claude in Semgrep's security tests. True?**

True, and Anthropic's case study calls the discovery counterintuitive. Semgrep's testing produced this finding: "We found that giving Claude more tokens for 'thinking' actually made it overly cautious about security issues, becoming too conservative in its assessments." The result is Semgrep's own and concerns its security assessments. It is reported for Claude without a version attached, and the only Claude version the case study names is Claude 3.7 Sonnet. Semgrep uses insights about model configuration like this one to fine-tune Claude's parameters for security tasks, with the goal of making it as effective as possible in real-world operations.